**Inspecting workflow runs and logs from a Claude conversation**

To debug a workflow on the 3B platform, a user can have Claude trigger it and then examine what happened. Four things are open to inspection: runs, executions, outputs, and logs. Claude gets this ability from the Tines 3B connector, listed in the Claude marketplace, whose tools include `execute`, `get_execution`, and `get_execution_logs`.